**Glossary: headers and fields in Compliance API error handling**

**HTTP status code.** Always non-2xx on a Claude Compliance API error. Together with `error.type`, it is part of the API contract, so handlers branch on it.

**`error.type`.** A value inside the `error` object of the JSON body, such as `invalid_request_error`. The body follows the standard Claude API error format, `{"error": {"type": ..., "message": ...}}`.

**`error.message`.** Readable text that is stable enough to paste into a runbook but might be reworded over time. On an ordinary 400 Bad Request, where the syntax was valid but a parameter or header was rejected or the API is not enabled, the message names the cause to fix before resending.

**`error.details.error_code`.** A code that some responses carry. It separates the few responses that share a status and type; when it is absent, the message does that job. Two codes change the handling of a 400: `transcript_page_read_limit_exceeded` rules out sending the same request again, and `api_key_not_restricted_to_organization` calls for a new key.

**`request-id`.** A response header. Quote its value when escalating a failure to support.

**`retry-after`.** The number of seconds to wait after a 429 Too Many Requests. Retry once that time has passed, and keep the pagination cursor (the client's position in a paged result) where it was.

**`x-should-retry`.** A response header that governs server-side failures. Read it before retrying a 500 Internal Server Error. The transient statuses 502, 503, 504 and 529 are retried with exponential backoff, meaning progressively longer waits, except when this header is `false`. Three cases fall outside that backoff rule: local sessions temporarily unavailable, a delete not run, and Security posture errors.